**How to point one application at Claude Opus 4.8 on several platforms**

A model ID is the string that tells a platform which Claude model should serve a request. Claude Opus 4.8 has three different IDs across seven platforms, so an application deployed in more than one place needs a lookup.

1. **Begin with the shared ID.** The plain string `claude-opus-4-8` works on five platforms: the Claude API, Microsoft Foundry, Claude Platform on AWS, and both variants of Claude Models on Google Cloud (Google managed and Anthropic managed).
2. **Add the two Bedrock forms.** Amazon Bedrock expects `anthropic.claude-opus-4-8`. Amazon Bedrock (bedrock-runtime) expects `global.anthropic.claude-opus-4-8`. Claude Platform on AWS takes the plain ID, so "running on AWS" does not settle which string to use.
3. **Keep the mapping in one place.** The keys in this JSON file are the application's own labels, and the values are the real IDs.

```json
{
  "claude_api": "claude-opus-4-8",
  "microsoft_foundry": "claude-opus-4-8",
  "claude_platform_on_aws": "claude-opus-4-8",
  "google_cloud_google_managed": "claude-opus-4-8",
  "google_cloud_anthropic_managed": "claude-opus-4-8",
  "amazon_bedrock": "anthropic.claude-opus-4-8",
  "amazon_bedrock_runtime": "global.anthropic.claude-opus-4-8"
}
```

4. **Record the lifecycle beside it.** Anthropic released Claude Opus 4.8 on May 28, 2026, and its status is "Active (legacy)". The model can still be used, and its retirement will come no sooner than May 28, 2027. That date is the earliest possible retirement, not an announced shutdown day.
5. **Schedule a look at the successor.** Claude Opus 5.6 is the current Opus model, and Anthropic suggests that users of Claude Opus 4.8 consider migrating to it. With a single mapping file, the ID part of that change touches one location.